Two things stay fixed for the rest of a conversation in which one Claude model refused a turn and another took it over. The first is the content: each block that finished is sent back without edits, in the form it arrived. The second is a request header. Later calls still need the beta header of Resumable Messages, the beta feature that allows this handoff on the Claude API and on platforms such as Amazon Bedrock (not in AWS GovCloud) and Microsoft Foundry. Its value is `resumption-2026-10-08`.